A regional manager responsible for sellers in several countries fears that advice will be good for big chains in one market and thinner for small sellers who speak another language. Anthropic's Grab case study speaks to that worry with a paired example. It says Claude's multilingual capabilities ensure that a small vendor in Bangkok receives the same quality of advice as a large restaurant chain in Jakarta, both in their preferred language. The advice comes through the Merchant AI Assistant, Grab's Claude-powered business advisor for merchant partners, which operates across Grab's 8 regional markets and handles multiple regional languages. The example differs in city and in business size, and the claim of equal quality is the case study's own; it names no Claude model version.